Kenji handles software setup for a furniture wholesaler's sales team. A rep has asked him to get a lead-finding add-on working in Claude, and he wants to know what has to be in place beforehand and how signing in works.

The add-on is Enrichley, a plugin on the Claude marketplace that finds, enriches and validates B2B (business-to-business) leads. It requires an Enrichley account with an active subscription, so an account without an active subscription does not meet the requirement.

Sign-in uses OAuth, a standard way of authorizing one service to connect to another. Enrichley's listing says the OAuth sign-in keeps the user's API key private; an API key is the secret credential that identifies an account to a service. Kenji confirms the subscription is active, adds the plugin to Claude and has the rep sign in through OAuth.